**Timeline: how Tribe AI's work with Anthropic developed**

This sequence follows the account of Jaclyn Rice Nelson, co-founder and CEO of Tribe AI. Anthropic interviewed her together with CTO Pooja Brown for a case study on scaling Tribe AI on Claude.

**Founding.** Nelson saw that AI would be the future of every business and that adopting such new and dynamic technology could be hard. She started Tribe to fill the gap between the AI technology coming from companies like Anthropic and the ability of enterprises to get value out of it. The question she puts to customers reflects that aim: if they rebuilt the company today with all of AI's capabilities, would they operate as they do now? "The answer is always no," she said.

**Working for Anthropic.** Anthropic was among Tribe's early customers. Nelson added that Tribe has used Claude since the beginning.

**Working with Anthropic.** Tribe became an Anthropic partner while also being a Claude customer. It tests its patterns on its own operations before offering them to others.

**Working with Anthropic's customers.** One engagement illustrates this stage. A global consumer brand, identified in the case study as a Fortune 100 retailer, brought Anthropic a high-priority, customer-facing flagship use case.

- *Before the visit:* Tribe met with the Anthropic sales team.
- *Day one of a two-day on-site:* the time went to a deep look at requirements.
- *Overnight:* Tribe used Claude to build a fully functioning prototype.
- *Within two months of the first conversation:* the project kicked off.